**Checking, setting and locking a virtual background in Zoom Client View**

A host who wants the virtual background locked in the Zoom Meeting SDK Web Client View passes `lock: true` to `lockVirtualBackground` on the `ZoomMtg` singleton. Applying an image as the background requires an `imageUrl`, given to `setVirtualBackground`, while the status is read through `getVirtualBackgroundStatus`. Whether the feature is supported at all appears in `data.result.isSupport`, the value returned to the `success` callback of `isSupportVirtualBackground`.

```javascript
// Lock virtual background (host)
ZoomMtg.lockVirtualBackground({ lock: true });

// Check support
ZoomMtg.isSupportVirtualBackground({
  success: (data) => console.log(data.result.isSupport)
});
```